A solo developer runs one scheduled inventory job and has been given an ID and a password-like string for it. She wants the simplest way to get the job into a Model Context Protocol (MCP) server.

The MCP OAuth Client Credentials extension supports client secrets for simpler deployments. The job sends `POST /token` directly to the authorization server's token endpoint with these values:

- `grant_type=client_credentials`
- its `client_id` and `client_secret`
- `resource=<MCP server URI>`

The response carries an `access_token`, which the job uses as a Bearer token in MCP requests. This simplicity has a cost. A client secret is a long-lived credential that grants access without user interaction. If it leaks, an attacker can silently authenticate as her application until the secret is rotated.